Keeping every tool of a remote Model Context Protocol (MCP) server available took no settings at all in the deprecated `mcp-client-2025-04-04` version of Claude's MCP connector: the server entry simply omitted `tool_configuration`. After migrating a Messages API request to the `mcp-client-2025-11-20` beta header, that server still gets an entry in the `tools` array. The entry names the server and leaves out both `default_config` and `configs`, as in `{"type": "mcp_toolset", "mcp_server_name": "example-mcp"}`. This object is known as an MCPToolset.